`cost_usd` is the value behind the two money columns, `$/run` and `spend`, in the status table that the `/claude-api hillclimb` loop writes after each eval round. It has two possible origins. When the full report viewer is on disk, the viewer derives it. Otherwise it is computed from each result row's `model` × `usage`.